**Context budget for the moment an Agent Skill fires?**

Under 5k tokens. That is the cost of Level 2, the body of `SKILL.md` with its instructions and guidance, and it is paid when the Skill is triggered, meaning a request matched the Skill's description and Claude read the file with bash.

Keep this number separate from the other two levels when you plan. Level 1, the `name` and `description` in the YAML frontmatter, costs about 100 tokens per Skill and is present from startup. Level 3, the bundled files, costs nothing until accessed. The under-5k figure therefore covers only the `SKILL.md` body, and any reference file Claude goes on to read adds its own tokens on top.